**Q: I set `NODE_EXTRA_CA_CERTS` in the `env` block of our repo's `.claude/settings.json`, and it seems to have no effect in cloud sessions. Is my path wrong?**

The path isn't what matters here. In an Anthropic-hosted cloud environment, Claude Code ignores proxy and TLS variables found in the `env` block of a repo's `.claude/settings.json`. `NODE_EXTRA_CA_CERTS` is one of them, and the mTLS client certificate variables are ignored too. The reason is that the hosting environment manages the session's API connection itself, so these keys from the repository aren't applied. Correcting the value or recommitting the file won't change the result in an Anthropic-hosted environment.